A museum's exhibit research assistant has spent its token allowance, summarized what it found on half of the artifacts, and ended its turn. The curator wants the rest, and the developer is unsure what to send next.

With task budgets, a beta feature that needs the header `task-budgets-2026-03-13`, a plain follow-up is enough:

```json
{ "role": "user", "content": "Continue." }
```

This message carries no tool results, so it begins a new agentic turn with a fresh budget. A turn is everything Claude does in response to such a message, across however many requests it takes.

One exception affects planning. Today, the countdown still counts the history of earlier turns for as long as that history remains in the context. If the assistant, running on `claude-opus-5-6`, keeps its first round of research in the conversation, those tokens count in the second turn's countdown.